**`messages.pop()` inside `add_results` (Python, Claude async tools)**

`messages.pop()` removes the previous results message so that it can be rebuilt. Anthropic's async tools example runs it only while `last_results` has entries. That dict maps each `tool_use_id` to its latest result, and storing a non-empty response empties it. After the pop, incoming results update the dict and its values form the `user` message.

```python
last_results: dict[str, ToolResultBlockParam] = {}


def add_response(content: list[ContentBlock]) -> None:
    if content:
        messages.append({"role": "assistant", "content": content})
        last_results.clear()


def add_results(results: list[ToolResultBlockParam]) -> None:
    if last_results:
        messages.pop()
    for result in results:
        last_results[result["tool_use_id"]] = result
    messages.append({"role": "user", "content": list(last_results.values())})
```